A solo developer is pricing a read-it-later app that summarizes saved links. The cost spreadsheet has a column for a per-page retrieval fee, and the developer can't find a number to put in it.

The column can be removed if the app uses the web fetch tool, which lets Claude retrieve full content from webpages and PDF documents. On the Claude API, web fetch comes at no additional cost. The developer pays only standard token costs for the fetched content that becomes part of the conversation context.

Spending therefore depends on how much content enters the context. An average 10 kB webpage uses about 2,500 tokens, while a 500 kB research paper PDF uses about 125,000. To enable the tool, add a `web_fetch` entry to the Messages API request's `tools`, and set `max_content_tokens` on it to guard against unexpectedly large content.